**The busy light that stays on**

Chidi added a "working" light to his team's chat front end for a TypeScript Agent SDK agent. It turns on for every task that starts, and it stays lit long after the agent has answered. Some of those tasks aren't part of the session's work at all, and the `ambient` field marks them.

In Agent SDK v0.3.247 or later, `ambient` is `true` on task messages for work such as tasks Claude Code runs for its own operation. Live-update watchers count as ambient too, even when the user asked for the watcher. Ambient tasks should be left out of activity indicators, so Chidi filters them before counting:

```typescript
if (message.type === "system" && message.subtype === "task_started" && !message.ambient) {
  active.add(message.task_id);
}
```

The field is optional, and it also appears on `task_notification` messages.